Rolling a Claude Design project's working tree back to an earlier saved version swaps out its current files for the ones stored in that version. The Compliance API keeps a record of each such rollback and names the affected project by its ID in the `design_project_id` field. In results from `GET /v1/compliance/activities`, look for activities whose type is `design_project_version_restored`.